Model Builder is a plugin listed in the Claude marketplace at claude.com/marketplace/plugins/model-builder. It builds four kinds of financial models live in Excel: DCF (discounted cash flow) models, LBO (leveraged buyout) models, 3-statement models covering the income statement, balance sheet and cash flow statement, and comps (comparable company analyses). Its marketplace tagline reads "DCF, LBO, 3-statement, comps - live in Excel".